**PowerPoint rules in applying-brand-guidelines**

For presentations, the `applying-brand-guidelines` example skill in Anthropic's claude-cookbooks repository defines four slide templates. The title slide carries the company logo, presentation title, date and presenter. The section divider shows a section title on a blue background. The content slide has a blue title bar over a white content area, and the data slide holds charts or graphs in the color palette. Layout rules include 0.5-inch margins on all sides, at most 6 bullet points per slide, and charts that use brand colors exclusively.